# Questions About Using entity-compliance Alongside a Registered Agent

These answers concern the entity-compliance skill, a filing deadline tracker in the corporate-legal plugin of Anthropic's claude-for-legal repository.

**Can the skill take the place of CT Corp or National Registered Agents?**
Not for companies with complex multi-entity structures, by the skill's own account. Such services have direct state relationships and dedicated compliance teams. The skill describes itself as best for smaller organizations that lack agent support, or as a lightweight layer over agent data for those that have it.

**What does an agent receive in a CSV export?**
The file holds one row per filing per jurisdiction, so a single entity appears once for each jurisdiction × filing type combination. It has fourteen columns: Entity Name, Entity Type, State of Formation, Formation Date, Status, Registered Agent, Jurisdiction, Qualification Type, Filing Type, Due Date, Last Filed, Last Fee, Good Standing Confirmed and Notes.

**Is text from a registered agent written into cells unchanged?**
The skill lists registered agent data, along with contract quotes, party names and CLM exports, as counterparty-sourced text that is attacker-controlled. It tells Claude to neutralize formula injection, meaning text that a spreadsheet would interpret as a formula, before writing any cell in Excel, Sheets or CSV output.

**Which characters cause the problem?**
A leading `=`, `+`, `-` or `@` does, as do certain whitespace characters such as a tab or line break. A cell that starts this way is interpreted as a formula or breaks the row structure.

**Can that step be skipped?**
The skill says "This is not optional." It treats a spreadsheet that triggers a macro, or exfiltrates data via DDE once opened in Excel, as a supply-chain attack on the user.